**What format does the database address take in the self-hosted Claude Managed Agents server chart? Does the password go in it?**

In `cma-server-values.yaml`, `database.url` takes a string of space-separated settings: host, port, user, database name, SSL mode and required authentication. The example below has no password in it, and the Secret `cma-server-db` keeps that as `PGPASSWORD`.

```yaml
earlierNames: false
database:
  url: host=10.20.0.5 port=5432 user=cma_server dbname=cma_server sslmode=require require_auth=scram-sha-256
environments:
  - name: default
    namespace: cma
```

Use your own database's address. Leave out `require_auth` if the database doesn't store passwords as SCRAM. A new Kubernetes install also sets `earlierNames: false` and the `environments` entry shown, with `name: default` and `namespace: cma`. The complete file has `image.registry` and a top-level `release` line as well.